A developer supporting a banking team wants to know how slide text must be laid out for the automated figure check, and which command runs it. In the ib-check-deck skill, part of the Pitch Agent plugin in Anthropic's anthropics/financial-services repository, the number consistency step relies on a script that expects markdown-like input with slide markers. Each marker is followed by that slide's text:

```
## Slide 1
[slide 1 text content]

## Slide 2
[slide 2 text content]
```

Once the text has been collected into a file in this shape, the skill has Claude run the extraction script on it:

```bash
python scripts/extract_numbers.py /tmp/deck_content.md --check
```